**Q: Once you know what an agent should have done, how does Ramp get it to actually do that, and what if it still can't?**

Ramp CTO Rahul Sengottuvelu, talking with Claude Code creator Boris Cherny in an Office Hours conversation, said the starting point is the correct trace, the sequence of steps the agent must take. His example was querying one source first, then querying other sources and reading the code in certain repos. With that sequence in mind, he said, you can shape the agent's trace "purely through prompts and tools and skills." For cases that still fail, he pointed to what he called an exponential increase in model capabilities. His advice was to trust that it will get there and, on that belief alone, "just ship it and wait."